Task 3 (Valuation Analysis) of the initiating-coverage skill, part of the equity-research plugin in Anthropic's anthropics/financial-services repository, produces a valuation analysis of 4-6 pages plus Excel tabs. The deliverable has five parts: a DCF (discounted cash flow) analysis with sensitivity tables, a comparable companies analysis, precedent transactions where they are applicable, a valuation football field, and a price target and recommendation. As with every output in the repository, it is draft analyst work staged for human sign-off.